**Q: We're on Claude Team, and a colleague mentioned there's a Salesforce thing we could turn on. What is it, and does our plan qualify?**

Your colleague most likely means Salesforce in Claude, a plugin listed in the Claude marketplace. Its listing sums up the purpose in one line: "Sell, market, quote, and serve B2B buyers, all from Claude." B2B means business-to-business, so the buyers in question are other companies, and the work happens from within Claude.

Your plan does qualify. Salesforce in Claude is generally available on two plans, Claude Team and Claude Enterprise, so an organization on Team is covered just as an Enterprise one is.